Anthropic's Applied AI team works at the intersection of product, research and the customers building on Claude. It reports seeing one pattern repeatedly: infrastructure is what separates a prototype from a production agent. In the team's account, a good prompt is not enough, because an agent needs somewhere to run the code it writes, credentials to reach data, observable sessions and infrastructure that scales with usage. The team adds that development cycles are all too often burned on security, state management, permissioning and harness tuning.